Consider an incident in which an Owner's account and a Tunnels API key may both be in someone else's hands, and the Claude Enterprise research preview MCP tunnel shows a **Beta token** or the text "Use connect tokens for this tunnel". Revoking every active key happens before anything else in this case. The compromised MCP tunnel procedure is next, and the case for the exposed key, which treats each tunnel's Beta token as exposed, follows it. A cluster or host exposed along with a key gets the identical sequence.